**When nobody can tell whether srt's sandbox account is kept out**

Some excluded profile paths accept no deny and resist examination, and Anthropic Sandbox Runtime (srt) on Windows (alpha) still starts the session. `getWindowsProfileReadWarnings()` returns `profile_exclusion_unverifiable` for them. The `cause` field names the obstacle (an access list the user may not read, an unknown sandbox account, a non-local drive, or a failed look), while `callerReads` records whether the user can read the content. Readable content behind a hidden access list is assumed readable by sandboxed commands too and joins the `unprotected` items, exclusions the sandbox account can read. The profile read grant labels this category `unverifiable`.